A finance chief asks a department head to justify an AI rollout with a cost figure for every task before teams have even settled into using it. Joel Hron, CTO of Thomson Reuters, takes a contrarian view of AI's return on investment that speaks to this situation. "If you try to optimize too much for the rate of return calculation, you miss the forest for the trees," he said in Anthropic's July 8, 2026 article. He wants teams to feel the cultural and mindset shift first and tune for cost per task afterward; in this view, the returns follow once the shift happens. Hron has not abandoned measurement. He still tracks traditional engineering measures such as DevOps Research and Assessment (DORA) and the time it takes to go from idea to production.